After downloading one set of filings yesterday, a developer tries to pull a different set today, and the download script halts. He is working in the knowledge-wiki quickstart of the anthropics/claude-quickstarts repository, where filings come in size tiers such as `core` and `quickstart`. The halt is by design: `fetch_data_room.py` stops when it finds another tier's files in `data_room/docs`. The folder's contents matter because the wiki build reads whatever is sitting there, so leftovers from yesterday's tier would be read alongside the new ones. The fix is to empty `data_room/docs` first and then fetch the tier he wants:

```bash
python3 fetch_data_room.py --tier=quickstart
```

The same step applies each time he switches to a different tier.